**Can careful URL checks replace network rules for a Claude browser agent?**

They can't. The function vetting `navigate` URLs has no view of the address a hostname resolves to, and the driver's request hook doesn't observe everything the browser sends. Both shortfalls apply to the browser toolset (beta, Python and TypeScript SDKs), and the control that covers them is an egress policy enforced by the container's network. One limit persists: if enforcement sits outside the container, as with a cloud firewall, traffic on the container's loopback isn't covered.